`~/.claude/skills/` on your computer is a folder that Claude Desktop doesn't copy to the remote machine of an SSH session, where Claude Code runs remotely. To use those skills, copy the folder to `~/.claude/` on the remote machine yourself, then start a new session. This differs from your Claude account's skills, most of which Desktop does copy to that machine.